When a member's request for a higher usage credit spend limit is granted, the Claude Compliance API feed (`GET /v1/compliance/activities`) can show who asked, which request it was, how much was approved and which limit resulted. The requester is in `requester_user_id` (a value like "user_01HX..."), the request in `spend_limit_increase_request_id`, and the approved figure in `amount`, counted in minor units, e.g. cents. The member's limit that the approval created or updated is in `spend_limit_id`. All of these are optional fields of the activity type `extra_usage_spend_limit_increase_request_approved`.